An IT administrator has been asked to look over a new Claude integration before the HR team adopts it. She wants the exact names of the operations that deal with staff records and workspace accounts.

The Windmill HR connector for Claude, listed in the Claude marketplace, publishes its tool names. Those for employees and members are:

```
employees_count
employees_groups_load
employees_query
employees_update
members_count
members_invite
members_query
```

Four begin with `employees_` and three with `members_`. They sit alongside the listing's "People data" feature, which says the connector can query and update employees, manage groups, and invite workspace members in the Windmill performance review platform. All of this access respects the user's Windmill role and permissions.